IAM roles granted on a Google Cloud project open every workspace in that project to their holders on Claude Models on Google Cloud (Anthropic managed). A team whose workspace has a spend limit could therefore still spend through another workspace. To control that team's costs, place it in a Google Cloud project of its own and apply a limit to that project's Anthropic organization.